**Which MCP proposal tied Final status to conformance tests?**

The Model Context Protocol (MCP) proposal that made conformance tests a condition for Standards Track proposals to become Final was written by Paul Carleton and created on 2026-03-27. It is a Process-type SEP (a numbered MCP proposal) that has itself reached Final status, and its number is SEP-2484. Anyone checking present-day rules should consult the current MCP specification and changelog, because SEP-2484 records the accepted design only and is not updated for later changes.